Four near-identical blocks of builder code clutter a solar installer's quoting service, one for each mix of "allow or refuse" and "agent tool or MCP tool". They all answer Claude Managed Agents tool calls that have paused for a decision.

A single Java lambda covers every case. A `BiConsumer<String, Boolean>` takes the ID of the paused call and the verdict, maps `true` to `Result.ALLOW` and `false` to `Result.DENY`, and sends the confirmation event:

```java
BiConsumer<String, Boolean> confirm = (toolUseId, allow) ->
    client.beta().sessions().events().send(session.id(), EventSendParams.builder()
        .addEvent(BetaManagedAgentsUserToolConfirmationEventParams.builder()
            .toolUseId(toolUseId)
            .result(allow
                ? BetaManagedAgentsUserToolConfirmationEventParams.Result.ALLOW
                : BetaManagedAgentsUserToolConfirmationEventParams.Result.DENY)
            .build())
        .build());
```

Inside the stream loop, each paused call then takes one line, `confirm.accept(call.id(), approve(event))`, where `call` is the tool-use event. The developer writes `approve()`: it asks a person or applies the team's own rule, and it denies when nobody is attending the run.